**How to create a first Claude API program in C#**

The Anthropic C# SDK is the official way to call the Claude API from C#. A working console program takes four steps: create the project, add the package, edit `Program.cs`, and run it.

```bash
dotnet new console
dotnet add package Anthropic
# edit Program.cs
dotnet run
```

The first two commands supply the `.csproj` project file and the reference to the `Anthropic` package, so `Program.cs` needs no package information of its own. Write it as a plain body, meaning `using` statements at the top and then top-level statements (code placed directly in the file rather than inside a type declaration):

```csharp
using System;
using Anthropic;
using Anthropic.Models.Messages;

AnthropicClient client = new();

var message = await client.Messages.Create(new MessageCreateParams
{
    Model = "claude-opus-5-6",
    MaxTokens = 1024,
    Messages = [ new UserMessageParam { Content = "Hello, Claude" } ],
});

Console.WriteLine(message);
```

This is the minimal non-beta request. It sends one user message to `claude-opus-5-6` with `MaxTokens` set to 1024 and prints the result. It compiles as written, and feature-specific fields can be added to `MessageCreateParams` afterward.

One project setting matters as the program grows. Example code for the SDK assumes `ImplicitUsings`, a setting that `dotnet new console` switches on. If you are working in a project that was created some other way, open the `.csproj` and look for `<ImplicitUsings>enable</ImplicitUsings>`. When that line is absent, write out whichever `using` lines your code depends on: `System.Linq`, `System.Collections.Generic`, `System.Threading.Tasks` or `System.IO`.